Listing a name in `mcp.allowed_hostnames` lets a self-hosted Claude Managed Agents server connect to that Model Context Protocol (MCP) host, but by default only at a public address. A hostname that resolves solely to private addresses passes the save step. The agent is stored, yet the tools from that MCP server are missing until private access to the host is configured.